**How far into the Compliance API can a Console Admin API key go?**

*Feed only? Safety Cases too? Trying to map the limits before I build.*

It has two possible areas of reach, and each depends on when the key was made. A Console Admin API key (`sk-ant-admin01-...`) reads the Activity Feed if it was created while the Compliance API was on for the organization. It reaches Safety Cases and Safety Notices only if it was created while the Safety Cases API was available to the organization. A key that predates that availability doesn't pick up the access later, so you would create a new one.

Everything else is out of bounds. A Compliance API endpoint that needs any other scope responds to a Console Admin API key with 403 Forbidden.